**An artifact survives while the scheduled tasks vanish**

A Slack channel's scheduled tasks are gone from Claude Tag, most artifacts published from it are gone as well, yet one artifact still exists. Either a person now owns that artifact or it predates the channel's current ID, and both kinds can be left behind. The operation that produces this pattern is channel removal, which deletes routines (the name for those scheduled tasks) and the channel's published artifacts. Claude Enterprise organizations reach it through the beta Claude Tag API, and it has no undo.